Check which features your application relies on before you place its Claude Platform workspace under a key that you hold, because such a key turns some features off and can't be detached later. Anthropic recommends making that check first. Two further effects also last: a switch to **Legacy ZDR** becomes unavailable to the workspace, and Access Transparency may be enabled, with no way to disable it. All three follow from attaching a customer-managed key (CMEK) in the Claude Console.